`usage.input_tokens` and `usage.output_tokens` add up only the non-compaction iterations of a Claude Messages API request that uses threshold compaction (beta `compact-2026-01-12`, automatic summarization at a token trigger). Tokens spent on the summary step are excluded. For example, a response can show a top-level `input_tokens` of 23,000 while its `compaction` iteration consumed another 180,000. The total consumed and billed comes from summing every entry in `usage.iterations`.